An internal support analyst is helping a colleague who says he switched off Claude's memory and the search of earlier chats. She looks through the organization's activity log for a setting called "memory" and can't identify one.

In the Claude Compliance API feed, `GET /v1/compliance/activities`, personal setting changes appear as `claude_user_settings_updated` activities, and the memory setting there is named `enabled_saffron`. The other setting to look for is `past_chat_search_enabled`. Changes to these two are recorded only when the setting is saved for one organization, so a missing entry doesn't prove that her colleague changed nothing.

When an `enabled_saffron` entry does appear, a missing or null value means the user's stored settings don't decide memory and the default applies. The organization's settings can also keep memory off regardless of the user's choice.